**A conversation before the first planning meeting**

*A platform engineer and a new teammate discuss connecting agents to an internal inventory service.*

**Teammate:** The inventory MCP server sits behind an authorization server. Do we paste a token into each agent's setup?

**Engineer:** We can avoid supplying one. Self-hosted Claude Managed Agents has workload authorization grants, or WAG, as part of agent identity. Our server obtains an OAuth access token for each agent. Bear in mind that grants are in beta.

**Teammate:** I can't see anything about self-hosting when I log in.

**Engineer:** Access is requested through the Anthropic account team. Our Claude Console organization already has it, so sign in to the Claude Console and switch to that organization.

**Teammate:** What has to be ready on our servers?

**Engineer:** All of them must be on the latest release, not only one. We need an API client that points at our server. And we need an issuer and signing key that belong to this deployment alone.

**Teammate:** How careful must we be with that key?

**Engineer:** Very. Possessing it means being able to sign as any agent. If it leaks, it goes on working until every authorization server has dropped it.

**Teammate:** The inventory team sent me `https://inventory.example.com/mcp?region=east`.

**Engineer:** That URL won't qualify. The scheme is right, since it must be `https`, but a query isn't allowed, and neither is a `%`. Ask them for a URL without one, and ask whether the server uses the streamable HTTP transport, which is required.

**Teammate:** They mentioned that they run Keycloak.

**Engineer:** That open-source server is an option, with extra setup. Otherwise the authorization server has to be one that fits the requirements for grants.